# Briefing: Who Reads Each Part of an MCP Tool Definition

A tool registered with v2 of the MCP TypeScript SDK carries several pieces of metadata, and the mcp-builder skill's Node/TypeScript v2 guide assigns them to different audiences.

**For the model.** Two kinds of text serve as documentation. The first is the tool's `description`, which the guide identifies as what the model reads when deciding whether and how to make a call. It should explain the tool's function and return value, point to a sibling tool where that one fits better, and include one or two example requests. JSDoc comments are not extracted and cannot substitute for it. The second is the `.describe()` text on each field of the Zod input schema. That text becomes the argument's JSON Schema `description` and is the only documentation the model has for the argument.

**For the client.** Annotations are hints that a client might use to auto-approve read-only tools or to confirm destructive ones. There are four: `readOnlyHint` for a tool that modifies nothing, `destructiveHint` for one that may delete or overwrite data, `idempotentHint` for one whose repetition with identical arguments has no extra effect, and `openWorldHint` for one that contacts an external system, which covers most API tools. None of them changes how the SDK executes the tool.

**For the SDK and the handler.** The `inputSchema`, written as `z.object({...})` or as `z.strictObject({...})` when unknown arguments should be rejected, does affect execution. The SDK validates arguments against it before the handler starts, generates the client-facing JSON Schema from it, and infers the handler's argument types so that no annotation is needed. Fields given a `.default()` are optional to the caller but always arrive in the handler's arguments.